On Microsoft Azure, Claude is reached through a platform that Anthropic operates. A developer building there should keep Messages and Token Counting requests at or under 32 MB, the size that the platform supports, and should look up the current value in its documentation. A 50 MB Messages request, for instance, would be over that size. The Azure platform in question is Microsoft Foundry.